**Q: Is "deny by default" set up differently for built-in tools and MCP tools in Claude Managed Agents?**

The same setting covers both. In Claude Managed Agents (beta), each kind of toolset begins fully open: `agent_toolset_20260401` enables all eight built-in tools, and an MCP toolset enables every tool that its server exposes.

For either one, set `default_config.enabled` to `false`, then enable only the tools the agent needs, by name. The field is `defaultConfig.enabled` in the Java and PHP SDKs and `DefaultConfig.Enabled` in the C# and Go SDKs.

On an MCP toolset, this also means that tools the server adds later stay off. If the agent does not use an MCP server at all, remove that server.